The sole developer at a small web shop wants his Claude Code release command to stop and let him look things over before anything goes live, and he wants later editors to know the stop is deliberate.

"Decision point documentation," a pattern in the command-development skill of the plugin-dev plugin (GitHub repository anthropics/claude-plugins-official), marks such a pause with a comment and explains why the slash command cannot proceed automatically. In its example, the reason is that deployment is risky:

```markdown
Target: $1
Current version: !`cat version.txt`
New version: $2

<!-- DECISION POINT: User confirms configuration -->
<!-- This pause allows user to verify everything is correct -->
<!-- We can't automatically proceed because deployment is risky -->

Review the above configuration.

**Continue with deployment?**
- Reply "yes" to proceed
- Reply "no" to cancel
- Reply "edit" to modify configuration

[Await user input before continuing...]
```

The command shows the target, current version and new version, offers three replies, and awaits input. After the user confirms, all subsequent steps are automated.